**Two of us disagree in code review. One slices the message list at the summary after compaction, and the other leaves it whole. Who's right?**

Both approaches are valid on the Claude Messages API. With threshold compaction (beta `compact-2026-01-12`), the API ignores every content block that comes before a `compaction` block, the block that holds the summary. You can leave the original messages in the list and let the API remove the compacted content, or drop them yourself and send only the compaction block and what follows.

Async tools break the tie. A tool call can still be running at the `compaction` block, so leaving the list whole is the only option that is always safe there. Slicing is also wrong when the block's `content` is `null`, since nothing was compacted.